Claude Duet is Anthropic's app for busy professionals in which Claude comes to the user first as a proactive agent. The app gained new capabilities after its research preview, and Anthropic states that the latest of these are powered by its best models for knowledge work. Anthropic planned to show those capabilities at its live webinar on Dec 17, 2026.